**Issue ticket: "Show reasoning" panel is blank in the tutoring app**

**Reported behavior.** After the move to Claude Opus 5.6 through the Claude API TypeScript SDK, answers render normally, but the panel that shows the model's extended thinking is empty.

**First comment.** The rendering code is correct. A response with thinking carries `thinking` blocks alongside `text` blocks in `response.content`, and the app switches on `block.type`, sending `block.thinking` to the panel and `block.text` to the chat. The string that arrives in `block.thinking` is simply empty.

**Second comment.** Would adding `budget_tokens` bring the reasoning back?

**Third comment.** It would break the call. That parameter is removed on Opus 4.7+, Sonnet 5+ and Fable / Mythos 5/5.1/5.2, and sending it yields a 400, as it does on Claude Haiku 5.5. Adaptive thinking is what these models use.

**Cause.** The empty string is expected. On Fable 5/5.1/5.2, Mythos 5/5.1/5.2, Opus 4.7+ and Sonnet 5+, the `display` setting defaults to omitted, and a request has to ask for thinking text.

**Fix.** Add `display: "summarized"` inside the `thinking` object of the ordinary `client.messages.create` call:

```typescript
const response = await client.messages.create({
  model: "claude-opus-5-6",
  max_tokens: 16000,
  thinking: { type: "adaptive", display: "summarized" },
  output_config: { effort: "high" },
  messages: [{ role: "user", content: "Why is the sum of two odd numbers even?" }],
});

for (const block of response.content) {
  if (block.type === "thinking") console.log("Panel:", block.thinking);
  else if (block.type === "text") console.log("Chat:", block.text);
}
```